**The Anthropic Terraform provider: an overview**

The Anthropic Terraform provider manages an Anthropic organization and its Claude Managed Agents resources as code. A team describes what it wants in Terraform configuration files and then applies those files with Terraform. Anthropic maintains the provider, and its code is in the GitHub repository anthropics/terraform-provider-anthropic.

The provider is in public beta. Its README calls it "beta pre-release software" and says it is provided under the user's agreement with Anthropic, such as the Commercial Terms of Service, and under the Beta Services section of the Service Specific Terms. The same notice warns that, as development continues, "there may be breaking changes that require updates to your configuration." A configuration written for the beta may therefore need editing later.

Two Terraform version thresholds apply. The provider requires Terraform 1.0 or later. Setting write-only secrets raises the requirement to Terraform 1.11 or later, so an installation older than 1.11 but at least 1.0 meets the general minimum without meeting the minimum for that feature.

Documentation is kept in two places. The full documentation is at platform.claude.com/docs/en/cli-sdks-libraries/sdks/terraform. The Terraform Registry holds the reference material, with a page for every resource and every data source that the provider offers.